A runner in a Claude Code self-hosted environment (public beta on Team and Enterprise plans) is the program inside your network that takes a queued session and executes it. After a developer picks your environment, Anthropic's control plane places the session on that environment's queue. The runner claims the session, clones the repository the developer chose, and starts a Claude Code process on your host. It authenticates to your git host with credentials that you configure.